Claude Fable 5.2 earned better marks for writing than Claude Fable 5.1 from early testers, who placed its clarity at roughly the level of Claude Opus 5.5. Anthropic also tested the "Communicating clearly" text, a system prompt block that asks for plain, self-contained reports. On agentic tasks, adding it lowered the density of Claude Fable 5.2's final reports and cut the number of semicolons. On workflow automation tasks, it made sentences shorter.